**Is there a way to let Claude work with my Grafana setup without building an integration myself?**

Yes. The Claude marketplace on claude.com lists a plugin called the Grafana MCP Server. It is an MCP server, meaning it offers a set of named tools that Claude can use. The listing describes it as "An MCP server giving access to Grafana dashboards, datasources, alerting, and more". To install it, open its marketplace page and choose the "Add to Claude" button, which opens in a new tab. Among the listed tools are `get_dashboard_by_uid` for dashboards, `check_datasources_health` for datasources and `alerting_manage_rules` for alerting.